Before an earnings update is handed over, several conditions must hold: the rating and price target appear upfront, guidance changes are clearly documented, each figure and table cites where it came from, the listed sources have clickable hyperlinks, all 8-12 charts are embedded, beats and misses carry specific numbers, and the data is from the latest quarter. These items come from the pre-delivery quality checklist in the earnings command of the equity-research plugin in Anthropic's anthropics/financial-services repository.